Reading a URL and finding pages are separate jobs in Claude Managed Agents, handled by separate tools in the prebuilt `agent_toolset_20260401` toolset. An agent that must read a URL needs `web_fetch`, while one that must locate pages needs `web_search`. Setting `enabled: true` on a tool's `configs` entry turns that tool on. For an agent that only reads known URLs, the list looks like this:

```yaml
configs: [{name: web_fetch, enabled: true}, {name: web_search, enabled: false}]
```